Two people run a startup that turns sales spreadsheets into charts. Their agent needs to execute scripts, and neither founder wants generated code running on the same server as the web app. They have started sketching a container pool of their own and already dislike the thought of maintaining it.

Claude Managed Agents offers cloud sandboxes for this job. A cloud sandbox is an isolated Linux container on infrastructure that Anthropic manages, and it is the place where a session's tools and code run.

Both of the founders' worries are covered. Isolation keeps the chart scripts in a container apart from their app server, and Anthropic manages the infrastructure underneath it. Because the containers are Linux, the scripts and shell commands that the agent runs should be ones suited to Linux.